# Review: a draft plan for a Claude Code LLM gateway

An administrator submitted this plan for putting Claude Code behind the organization's LLM gateway, which forwards requests to a model provider:

> Developers get a short address that redirects to the gateway. The existing web application firewall (WAF) keeps inspecting all request bodies. No model routing is configured yet. We will not serve `GET /v1/models`. A provider credential is ready, and settings files go out through MDM.

**Short address: change this.** The gateway must serve HTTPS at the exact address developers receive. A redirect can drop the request body or strip the credential header on inference requests. Claude Code's model discovery also treats any redirect as a failure, which keeps the credential from leaking to a redirect target.

**WAF inspection: change this.** Exempt the gateway path from request-body inspection. Source code and XML-style tags in Claude Code prompts match cross-site-scripting body rules, so real sessions would get `403` even though short test requests pass.

**Model routing: add it.** Every Claude Code request includes a model name such as `claude-sonnet-4-6`, and the gateway must map each name developers use to an upstream model. Most gateway products keep that mapping as a model list or routing table in their own configuration.

**No `GET /v1/models`: acceptable.** The endpoint is optional. Serving it lets Claude Code populate its model picker from the gateway through model discovery.

**Provider credential and MDM: approved.** They cover two of the three prerequisites, namely a credential for the gateway to forward with and a way to deliver settings files to developer machines. Configuration management would also work for delivery. The third prerequisite, a gateway on your infrastructure that routes Claude model names, is met once the address and routing are fixed.